**Q: I added `CLAUDE_CODE_EVEN_MORE_DANGEROUSLY_SKIP_PERMISSIONS` to the `env` block of my Claude Code settings file, and dangerous deletes still prompt. Typo?**

Probably not a typo. Claude Code ignores this variable in a settings file's `env` block and reads it only from the environment it was launched in. Set it in your shell, then start `claude` from that same shell:

```bash
export CLAUDE_CODE_EVEN_MORE_DANGEROUSLY_SKIP_PERMISSIONS=1
claude --permission-mode bypassPermissions
```

The variable needs Claude Code v2.1.311 or later. It lets `rm` and `rmdir` commands on critical paths run unprompted in `bypassPermissions` mode, which means even `rm -rf ~` can run without asking. Keep it to an isolated environment you can afford to lose.